**Why Claude can't see files in a freshly imported project**

If Claude can't read a project's folder in Chat right after you bring the project over from claude.ai into Claude Desktop on third-party (3P), that is the expected state. The import attaches a folder to every project it brings, yet Chat has no access until you re-add that folder to the project. Someone who imported three projects repeats the step three times, once per project. An administrator's limits on which folders Claude may read can also apply. The fix is adding the imported project folder again from the project's page.